An IAM principal with the `AnthropicFullAccess` policy already has the action required to enable the Compliance API on Claude Platform on AWS. A principal without that policy needs `aws-external-anthropic:UpdateComplianceSettings` granted on `Resource: "*"`. With the permission in place, open platform.claude.com/data-controls/compliance, the Compliance page in the Claude Console, and switch on the toggle labeled **Compliance API**. Activity Feed requests return a 400 error while it's off.